**Q: Where do I actually add a Claude plugin, and what does it stick to: me or my laptop?**

It depends on the surface. For claude.ai chat and Cowork, add plugins on the plugins page at claude.ai/customize/plugins, either in claude.ai or in the Claude desktop app. That install belongs to your claude.ai account, for the organization you're currently in.

In Claude Code, type `/plugin` inside a session, or use `claude plugin install` on the command line. That install is attached to the machine, at one of three scopes: user, project, or local.

Put briefly, chat and Cowork read plugins from your account, while Claude Code reads them from the machine it runs on.